An energy group has a wind subsidiary and a grid subsidiary, each a Claude Enterprise (claude.ai) organization under the same parent organization. A developer at the wind business builds an access report that takes each team's attached role IDs and looks up their names. A few lookups report that nothing exists.

Two different scopes of ownership explain this. Groups, which connect members to custom roles, are shared across the parent organization and every organization under it. Custom roles are not shared: each organization keeps its own role catalog. When `GET /v1/organizations/rbac_roles/{rbac_role_id}` on the Admin API asks for a role belonging to a different organization under the same parent, it returns 404 for that key.

The report should expect this outcome when resolving a group's `role_ids`, print the bare ID for such a role, and continue with the rest.